An internal tools developer at a logistics company maintains a Claude desktop extension that her organization owns. She wrote a release tracker that listens for upload events, yet it stays silent each time an updated build goes out.

The tracker reads the Claude Compliance API endpoint `GET /v1/compliance/activities` and filters on `desktop_extension_uploaded` only. A new version of an existing org-owned desktop extension is recorded under a different type, `desktop_extension_version_uploaded`, so she should add it:

```http
GET /v1/compliance/activities?activity_types[]=desktop_extension_uploaded&activity_types[]=desktop_extension_version_uploaded&activity_types[]=desktop_extension_deleted
```

`desktop_extension_uploaded` covers a desktop extension being uploaded, and `desktop_extension_deleted` covers one being deleted. Each of those two types spans two scopes: the action can be global, taken by an admin, or org-scoped, taken by an org owner.